# How to take a transport problem to the MCP Transports Working Group

The Transports Working Group (WG) of the Model Context Protocol (MCP) evolves transport bindings, which cover matters such as framing, delivery, cancellation and connection lifecycle. It works problem-first, so a contributor starts by describing the problem and defines a solution only afterward.

1. **Write the problem down.** Create a core problem statement in the `modelcontextprotocol/transports-wg` GitHub repository. Its purpose is to get the WG aligned on what the problem is and what its requirements are.
2. **Define a solution with others.** Work with the other participants who are interested in the problem.
3. **Review and iterate.** Revise the solution so that it addresses the feedback the WG gives.
4. **Present it as an SEP.** An SEP is the form in which a solution goes to MCP's Core Maintainers, through the SEP process. This step follows the WG reaching consensus under its decision-making process.

Two resources help along the way. The repository's `proposals` directory holds proposals and decision records, and its `meetings` directory holds meeting notes, so you can read what the group has already considered before drafting your statement. The WG also has a regular weekly meeting. Look up the current time and the details for joining at meet.modelcontextprotocol.io.

The order of the steps matters most at the two ends. The problem statement comes before any solution is defined, and the presentation to Core Maintainers comes after WG consensus.